**Reference entry: network events in Claude Tag**

*Definition.* Network events are the entries in the **Network events** export on the **Activity** page of Claude Tag, the product that runs Claude in Slack. They describe outbound requests Claude makes through Agent Proxy or through a self-hosted Agent Proxy.

*Coverage.* Anthropic can keep them for Claude Tag sessions and for the sessions and routines those sessions start. Recording is best-effort, so the export isn't guaranteed to be complete, and organizations with some compliance settings get no network events.

*When an event exists.* For a self-hosted Agent Proxy, Anthropic can keep an event when it allows a request, and for most, though not all, requests it refuses.

*Fields in every self-hosted Agent Proxy event.*
- The host
- For a check on one request, the method and the path, without the query string
- Anthropic's decision, and the reason for a refusal
- The rule and the credential that applied, including the credential's name
- The time
- IDs for the session, its Slack threads, the members who posted in them, and the Claude accounts that own and started the session

Headers are never part of these events.

*Fields that depend on the kind of traffic.*

| Traffic | Response status | Bodies |
| :- | :- | :- |
| A request the proxy forwards | Not held | Not held |
| GitHub traffic the proxy relays to Anthropic | Held | Up to the first 4 KB of the request body and of the response body |

*Warning.* Anthropic strips common secret patterns from those GitHub bodies, and strips the credential values it added from the response body, but only on a best-effort basis.